`input_examples`, the optional array of sample inputs on a Claude API tool definition, has a token cost. Each example increases the request's input tokens. An example made of a few flat values adds about 100 tokens, while one containing nested objects adds about 200. At those rates, three flat examples on a tool come to roughly 300 additional input tokens.